# Worked example: deleting a draining bucket's record with the Admin API in Python

An organization on Claude Platform has detached its Amazon S3 bucket from every workspace that used it for Enterprise Frontier Safeguards (EFS, in beta). The status is now `draining`. The organization wants to delete the storage destination, which the Admin API calls External Storage: Anthropic's record of the bucket.

Eligibility comes first. Anthropic's records show that this organization uses Claude for internal tools alone, which Claude Platform requires for this delete. On Claude Platform on AWS, the delete is unavailable once a workspace has used the destination. An organization that can't delete should talk to its Anthropic account team before removing Anthropic's access.

Next, the team waits for `slab/` and `media/` to be empty, at the bucket's top level and under `safeguards-data/`. Most objects disappear a few days after the retention period ends for the last data sent. Deleting earlier would lose data with no warning from Anthropic.

Then the team sends the delete with the Python SDK:

```python
client = anthropic.Anthropic()

deleted = client.beta.organization.external_storage.delete(
    "estrg_01SDCCSbTxrXDpWc1phhtcfK"
)

print(f"id: {deleted.id}")
```

One call isn't enough for a draining bucket. The first returns a 400 error with `external_storage_in_use`. The team gets the External Storage, sees that `status.removal_started` is `true`, and resends the delete every few minutes until it succeeds. In the Claude Console, the equivalent is **Delete** in the row's menu on the Data retention page, followed by **Finish deleting** if the row lingers for a few minutes.

Success leaves the bucket's contents in place. Transcripts, Safety Cases and the team's responses may remain readable to anyone with access to the bucket and its key. The team empties it, earlier versions included, before any reuse as customer-owned storage.